Claude for Outlook, Anthropic's add-in for Microsoft Outlook, gained support for recurring meetings in an update announced on December 16, 2026. Anthropic listed the addition among the new email and meeting features in its post "Advancing Claude for Microsoft 365", the same post that made the add-in generally available on all paid plans.